**Q: `pip install anthropic` worked for Python, so I figured every language's Claude package is simply named `anthropic`. Right?**

The name changes with the ecosystem. These commands install the Anthropic SDK for TypeScript, C# and Go:

```bash
# TypeScript
npm install @anthropic-ai/sdk

# C#
dotnet add package Anthropic

# Go
go get github.com/anthropics/anthropic-sdk-go/v2
```

On npm the package is `@anthropic-ai/sdk`, with the `@anthropic-ai` prefix. The .NET package is `Anthropic`. For Go you give the full module path, including the `/v2` at the end. The Claude API quickstart runs each command inside a freshly created project: after `npm init -y` and `npm pkg set type=module` for TypeScript, after `dotnet new console -n ClaudeQuickstart` and `cd ClaudeQuickstart` for C#, and after `go mod init claude-quickstart` for Go.